**Telling a 529 from a 429 during retries**

A 529 response and a 429 response once shared the label `'rate_limit'` in the Claude Agent SDK for TypeScript. Release 0.3.150 separated them, which means that a check for `error === 'rate_limit'` alone stops catching 529. One fix is to test the status number:

```ts
if (message.error_status === 529) {
  // handle the 529 case
}
```

The other fix is to accept `'overloaded'` as well, the value that the `api_retry` system message was changed to report for 529, while 429 keeps `'rate_limit'`.